About one day instead of about three: that was the change in the time T-Mobile engineers needed for screen and analytics development, as Anthropic reported in its article of December 17, 2026. The article expressed the gain as a 3x acceleration and credited it to T-Mobile's in-house AI development platform, where engineers work with Claude. That platform is named NexCode.